Fans of a long-running science-fiction show maintain a wiki of about 700,000 words, and a developer hopes to load all of it into a single Claude Haiku 5.5 request for a lore bot. His size check assumes that a million tokens holds 750k words.

That ratio belongs to models from before the current tokenizer, which was introduced with Claude Opus 4.7. A tokenizer determines how text is split into tokens. On the current one, Claude Haiku 5.5's context window of 1M tokens holds roughly 555k words, or about 2.5M Unicode characters.

By that estimate, the 700,000-word wiki is too large, and the bot should send a selection of articles instead. The size check can compare against roughly 555k words or 2.5M characters, treating either number as an approximation.